**Why an eval keeps running after a Claude application launches**

An eval is a set of test cases, each pairing an input with the answer you expect, and all the cases together form the full suite. Launch does not end its usefulness, because two things go on changing. The team keeps editing the prompt, and any edit can break an answer that used to be right. Real inputs also shift until they no longer resemble the ones that were tested. The eval therefore has two jobs: checking every edit before it ships, and checking live traffic after it has shipped.

Claude Academy's lesson on evals in production divides the work into four steps:

1. Run a few cases on every pull request.
2. Keep a pull request from merging until it passes.
3. Run the full suite as one batch.
4. Grade a sample of live traffic every night.

The first two steps rest on a smoke eval, a subset of the full suite small enough to finish while you wait. It runs in CI (continuous integration), and its score passes or fails a check on the pull request.

The third step applies whenever the prompt or the model changes. The full suite goes through the Batch API, which charges half the usual price for input and output tokens and has you collect the answers later, usually within the hour.

The fourth step targets drift, the slow loss of accuracy that comes as real inputs change. A suite knows only the inputs that existed when it was built, so CI can stay green while answers to a new input format get worse. Grading 1 to 5% of live traffic each night exposes this, and that range is a starting point to tune for your own traffic.